**Voyage AI TypeScript client plus a MongoDB Atlas key: any extra config?**

Yes, one setting. When your credential is a model API key created in MongoDB Atlas, the official Voyage AI TypeScript client needs its `environment` option set to this value:

```text
https://ai.mongodb.com/v1
```

That URL matches the base of the Atlas Embedding and Reranking API, whose embeddings endpoint is `https://ai.mongodb.com/v1/embeddings`. Note that the `environment` value stops at `/v1`. One exception on hosts is worth knowing: Atlas model API keys work with `ai.mongodb.com` unless they are scoped to a geography, in which case they use that geography's endpoint. MongoDB's documentation on accessing Voyage AI models covers the TypeScript client in more detail.